**Q: Writing a Go service that provisions Claude Platform user profiles. I'd like the eligibility mark set at creation instead of in a second call. Does it differ for EFS and ZDR?**

One request can do both, and it's identical for Enterprise Frontier Safeguards (EFS) and zero data retention (ZDR). Add two things to the user profile create request: the `platform-efs-attestation-2026-11-05` beta and the policy attestations field, with the same content you'd use to mark an eligible end customer. In Go and C# that field is `PolicyAttestations`, in Java and PHP it's `policyAttestations`, and otherwise it's `policy_attestations`. This is a beta feature, so in the SDK and the CLI you call the beta create method and pass the beta.